**Export parameters required by tres-report-create**

The tres-report-create skill in the TRES Finance plugin says to always include four export parameters. `exportFormat` is the UPPER_CASE value from the report catalog. `exportName` is a descriptive, unique name, used later to match the report when polling. `currency` is `"usd"` unless told otherwise. `outputFormat` is `"CSV"` for downstream analysis or `"XLSX"` if the user wants a spreadsheet. The exception is `loginHistoryExport`, which takes no currency.

```json
{
  "exportFormat": "BASIC_RAW_TRANSACTIONS",
  "exportName": "Transaction Ledger Q1 2025",
  "currency": "usd",
  "outputFormat": "CSV"
}
```